**Code review: error handling written before Anthropic Java SDK 3.5.0**

The pull request upgrades a service that uses the Anthropic Java SDK to version 3.15.0 and leaves this handler untouched:

```java
try {
    sendRequest();
} catch (UnexpectedStatusCodeException e) {
    // expected to cover 408 and 409
    scheduleRetry();
}
```

**Blocking: the comment is out of date.** Version 3.5.0 (2026-11-04) added exception classes for HTTP statuses and API error codes. From then on, 408, 409, 412, 413, 431 and 499 throw classes of their own and no longer `UnexpectedStatusCodeException`. Please handle the dedicated classes for 408 and 409.

**Suggestion: log the structured fields.** The same release put `errorCode()`, `errorDetails()`, `type()`, `apiMessage()`, `requestId()` and `workspaceId()` on `AnthropicServiceException`, and it added error details types and new error type values.

```java
static String describe(AnthropicServiceException e) {
    return e.type() + " " + e.errorCode() + " " + e.apiMessage()
        + " request=" + e.requestId() + " workspace=" + e.workspaceId();
}
```

**Question: which of the newer codes can this service meet?**

- For message calls and billing, 3.10.0 (2026-11-17) added `contract_spend_limit_reached` on messages, `user_profile_billing_not_authorized`, and codes for linked billing refusals, alongside beta support for the `billing_policy` request parameter.
- For images, 3.12.0 (2026-11-20) added `image_dimensions_too_large`.
- For the Admin API, `sandbox_egress_restricted` reached write methods in 3.7.0 (2026-11-09) and plugin methods in 3.11.0 (2026-11-19), and 3.15.0 (2026-11-30) added `api_key_requester_unconfirmed`.
- For workspace updates, 3.15.0 also added `user_profile_cleared`.